**Server-side or client-side fallback on Claude: when should the retry *not* happen on the server?**

Server-side fallback is the beta Messages API feature in which the API retries a refused request on another model within one call. Choose client-side fallback over it in two cases: you want the SDK to be the one that retries, or server-side fallback isn't available for your model or platform (it runs on the Claude API and on Claude Models on Google Cloud, Anthropic managed). A third case calls for a different route. If the replacement model depends on your app's own logic, follow the approach of retrying the refused request on another model, with your app making the choice. One request can't combine `fallbacks` with the client-side fallback middleware.